One codebase, two deployments: an interior-painting estimator runs its agent on the Claude API for some franchises and on Claude Managed Agents for Amazon Bedrock for others. The agent keeps notes on each customer's rooms and colours. The developer defined a single constant for the header on those note-keeping calls and now wonders whether it is valid for both.

It isn't. These calls go to memory store endpoints, which are beta, and the value expected in the `anthropic-beta` header varies by platform.

Claude API (`/v1/memory_stores` and sub-resources):

```http
anthropic-beta: agent-memory-2026-07-22
```

Claude Managed Agents for Amazon Bedrock:

```http
anthropic-beta: managed-agents-2026-04-01
```

The constant should become a per-deployment setting. Merging the two values into one shared header is no shortcut, because a Claude API memory store request that contains both returns a `400` error.